An IT manager is deciding who in her company should get access to an AI coding tool, and her first instinct is to limit it to the software team. Quantium's experience shows a wider group of users. Justin Spratt, Executive, AI Partnerships at Quantium, the AI and data analytics company headquartered in Australia, told Anthropic in a Q&A that Quantium had rolled Claude Enterprise out to all 1,200 of its employees. Of those, he said, 600 were on Claude Code. That group went beyond engineers: according to Spratt, it covered data scientists, engineers, consultants and back office team members. The figures are Spratt's own account of Quantium's internal Claude deployment at the time of the interview.